Worker teardown is the cleanup that a self-hosted worker for Claude Managed Agents (beta) performs when it is canceled during a session. The worker shuts the session down before exiting, just as it would after a stop request for that session. With memory stores attached, teardown also uploads new and changed files and removes the store directories. Deletions are the exception: none are sent, so a memory the agent deleted remains in the store unless an earlier sync had already deleted it there.